# Decision guide: tracking background work in the Claude Agent SDK for TypeScript

Work can happen outside the main turn in several forms. Pick the signal that matches the kind of work.

**You want an MCP task to run in the background.** MCP (Model Context Protocol) task support reached SDK sessions in version 0.3.319. Three conditions apply: the environment has `CLAUDE_AUTO_BACKGROUND_TASKS=1`, the session uses streaming input, and the provider is not Bedrock, Vertex or Foundry. The task then runs in the background, and its `task_type` is `"mcp_task"`.

**You want progress text while a subagent works.** Use `agentProgressSummaries`, but do not treat the summaries as a steady signal. Version 0.3.318 changed their timing: while the subagent is waiting for a response on a prompt cache that is likely cold, a summary can be held for up to 5 minutes. If the subagent ends first, that summary is never sent.

**You want to process several subagent reports.** In auto mode, version 0.3.321 made queued reports share a single model call. Count on one message and one result per report, and expect every result but the last to have an empty `result` and `num_turns: 0`.

**You want to know which scheduled item fired.** Read the `started` frame of `command_lifecycle`. Version 0.3.307 added `wakeup_source` to that frame for a scheduled wakeup or task, along with `scheduled_for`, which applies to a wakeup. The related capability is named `lifecycle_wakeup_source_v1`.

| Work | What to read |
|---|---|
| MCP task | `task_type` `"mcp_task"` |
| Running subagent | progress summaries |
| Queued reports | per-report results |
| Scheduled wakeup or task | `wakeup_source` |